Power of a point and inversion are two circle tools in `solver_heuristics.md`, a reference file of Anthropic's math-olympiad plugin. Power of a point states that for a point P and a circle, PA·PB is the same for every line through P meeting the circle at A and B; it turns ratios into equalities. Inversion about a well-chosen center is recommended when a figure has many circles or tangencies, because circles through the center become lines and tangencies become simpler.